Claude Opus 4.7 calls tools less often and reasons more than Opus 4.6 did, according to Anthropic, which says this produces better results in many cases. Some users want heavier tool use, such as more aggressive search or file reading during agentic work. Anthropic's April 16, 2026 article on Claude Code advises them to provide guidance that explicitly describes when and why the tool should be used.